Sam leads a team of eight engineers, and his two senior reviewers are worn out. Much of their review time goes to spotting plain bugs, such as a missed null check or an off-by-one loop, instead of weighing design. His fix so far is a checklist asking authors to reread their own changes, which gets skipped on busy days.

Code Review, one of the Claude Code integrations, suits this problem. It reviews every pull request automatically, so coverage doesn't depend on someone remembering to ask. Its purpose is to catch bugs before human review begins. For Sam's team, that means each PR gets an automated pass first, and the senior engineers come in afterward. Code Review is listed separately from the GitHub Actions integration, which runs Claude in a CI pipeline and also handles issue triage and scheduled maintenance.